**Skills are basically just text instructions for Claude, so there's no harm in installing any I come across, is there?**

There can be, and skills aren't only text: a skill is a directory that can include scripts and resources as well as instructions. Two risks are the most significant when you use skills in Claude. The first is prompt injection, which allows Claude to be manipulated into executing actions you didn't intend. The second is data exfiltration, caused either by malicious package code or by data leaks triggered through prompt injection. Because of both, install skills only from trusted sources.